Cross-referencing is the second step in the assessment process of the claude-md-improver skill, the CLAUDE.md Management plugin's tool for auditing CLAUDE.md files. It compares the file with the actual codebase through three checks. The documented commands are run, either mentally or actually. Referenced files are checked to see that they exist. The architecture descriptions are verified. Scoring of the rubric's criteria comes after this step.